**An early adopter finds some actions switched off**

A law firm linked Claude to Microsoft 365 back when it could only search and read. Now a paralegal asks Claude to make a change there and finds the action unavailable, though nobody remembers disabling it.

Organizations that used Claude's Microsoft 365 connector before write tools or the Teams write tools launched have some write tools blocked by default until at least December 9, 2026. The firm's admin doesn't have to wait: each tool's setting can be chosen now in Organization settings > Connectors. Setting a tool to Always allow, which may let Claude use it without asking, turns it on right away.

On or after December 9, 2026, any such tool an admin hasn't changed will be set to Always ask, unless the whole connector is Blocked. HIPAA-enabled organizations aren't part of these changes.